A wrong project or a wrong workspace is worth ruling out when Claude Code, connected to Claude Models on Google Cloud (Anthropic managed), keeps reporting `Google Cloud authentication failed` even with refreshed credentials. A mismatched workspace is corrected by putting your workspace ID in `ANTHROPIC_GOOGLE_CLOUD_WORKSPACE_ID`. A mismatched or missing project is corrected by putting your Google Cloud project ID in `ANTHROPIC_GOOGLE_CLOUD_PROJECT`. Both fixes end with restarting Claude Code. To see which one applies, run `/status` and read the `Workspace ID` and `GCP project` lines.